The closest-model match, as described in the platform-analytics rules of Anthropic's Claude for Financial Advisors plugin, is the model that a connected platform finds nearest to a portfolio's equity split. The match belongs to the platform, not to Claude. Claude is told to report it plainly as the platform's nearest match, and never to frame it as a judgment that the household's split is right or wrong.